**Keeping a gateway key from being overridden in Claude Code GitHub Actions**

A gateway key placed in `ANTHROPIC_API_KEY` on a Claude Code GitHub Actions step can be overridden by an input left on the same step. When moving a workflow to an LLM gateway (a proxy that an organization runs in front of the model provider), delete that input, which is named `anthropic_api_key`. A step that ends up with no inputs should lose its `with` key too, leaving a shape like this `x-api-key` gateway example:

```yaml
steps:
  - uses: anthropics/claude-code-action@v1
    env:
      ANTHROPIC_BASE_URL: https://llm-gateway.example.com
      ANTHROPIC_API_KEY: ${{ secrets.GATEWAY_API_KEY }}
```